**Working with files through the Claude API**

A developer who needs to send a file up, see which files exist, fetch a file's content, read its metadata or remove it has one operation for each of those five jobs in the Claude API. Every one of them is reached through a path that begins with `/v1/files`. Together they make up the beta Files API, where they are named Upload File, List Files, Download File, Get File Metadata and Delete File.

```http
POST   /v1/files                     (Upload File)
GET    /v1/files                     (List Files)
GET    /v1/files/{file_id}/content   (Download File)
GET    /v1/files/{file_id}           (Get File Metadata)
DELETE /v1/files/{file_id}           (Delete File)
```